**Does every MCP tunnel connector need extra OAuth work, or only some?**

Only some. For a Claude Enterprise MCP tunnel, special handling applies when the OAuth authorization server is inside your network, or when its source-IP allowlist blocks Anthropic. If neither is true, the Owner follows the standard steps for a custom connector.

If either is true, answer two questions first. Does the authorization server have a route on the tunnel? If so, does it use split metadata? With no route, set up OAuth sign-in in place of the standard steps. With a route and no split metadata, set the **Tunnel OAuth configuration** in place of them. With both, check `authorization_servers` in the MCP server's `/.well-known/oauth-protected-resource` for the route's hostname, then continue with the standard steps.